Several versions behind, the maintainer of a music school's lesson-scheduling agent wonders whether a fix in one of the skipped versions asks her to swap out any keys. She hopes not to learn about it after the fact.

Self-hosted Claude Managed Agents records this in `CHANGELOG.md`, which is included in the new release's archive. She opens that file and reads the entry for every release later than the one she has installed, looking for security fixes that call for replacing keys. The same entries describe the less common changes that may affect her deployment.

One part of the changelog she sets aside: its upgrade procedure. The steps that she carries out come from Anthropic's upgrade guide, which takes the place of the changelog's procedure.